Four of Kenji's five one-click email operations are available in his chat assistant, but the new one for archiving newsletters is missing. The console shows "Invalid action template archive-old-newsletters.ts: missing config or handler".

That warning comes from the TypeScript `ActionsManager` class, defined by the Actions Specification (v2) of the email-agent demo in the anthropics/claude-agent-sdk-demos repository. It registers an action template file only when this check passes:

```typescript
if (module.config?.id && typeof module.handler === "function") {
  this.templates.set(module.config.id, {
    config: module.config,
    handler: module.handler
  });
}
```

The module must export a `config` (the template's metadata) that has an `id`, and a `handler` that is a function. The template is keyed by `config.id`, not by its file name. A file that fails the check is skipped with the warning, so Kenji should confirm both exports. If the import itself throws, the error is logged and the other templates still load.